The DataHub Skills plugin in the Claude marketplace provides five slash commands whose names begin with `/catalog-`. `/catalog-enrich` adds or updates metadata in DataHub: descriptions, tags, glossary terms and ownership. `/catalog-lineage` explores lineage, traces data dependencies and performs impact analysis. `/catalog-quality` manages data quality through assertions, incidents and subscriptions. `/catalog-search` searches the DataHub catalog and answers questions about the user's data. The fifth, `/catalog-setup`, sets up the DataHub connection.